**529 right after deploying a new output schema**

*Shipped a schema change, got a 529, and a teammate saw a 429. Roll back?*

A later retry is the remedy here. The Claude API can return a 429 or 529 error while it compiles a JSON output schema for structured outputs. That happens before Claude runs at all, so the request never reached generation. Wait, then send the request again.

Problems with the schema's content look different. A schema with unsupported features or a nonstandard keyword is rejected with a 400 error, and one that is too complex can return `Schema is too complex for compilation.` Those cases call for changes to the schema or the request.